**Restricting Cowork web access that egress permissions miss**

Tightening network egress permissions leaves web search and Claude in Chrome untouched in Claude Cowork, since those permissions don't extend to them. An owner on a Team or Enterprise plan who wants either one off has to disable it directly. For web search, which can be turned off for both Cowork and Chat, go to **Organization settings > Capabilities**. For the Chrome feature, use **Organization settings > Claude in Chrome**.